**Querying the Federal Register API for a specific regulator**

A Federal Register API query by agency needs that agency's slug. DOL is `labor-department`, HHS is `health-and-human-services-department`, and FCC is `federal-communications-commission`. The FTC uses `federal-trade-commission`, the SEC `securities-and-exchange-commission`, and the CFPB `consumer-financial-protection-bureau`. When an agency falls outside these six, the options are to look up its slug at federalregister.gov/agencies or to use direct RSS instead. California's CPPA is followed through RSS only, at cppa.ca.gov/feed. These values and fallbacks are given by the `reg-feed-watcher` skill in the regulatory-legal plugin of Anthropic's claude-for-legal repository.